A sports-science graduate who has just learned Python wants a complete, realistic exercise in improving instructions for Claude. Abstract tips have not stuck, and he would rather follow one task from a rough first try to a measured result.

Claude Academy's "Claude with Amazon Bedrock" course teaches prompt engineering, the step-by-step improvement of a prompt, through a single worked example. The task is a prompt that generates one-day meal plans for athletes. It works from four inputs: the athlete's height, weight, physical goals and dietary restrictions.

The prompt is tested with an improved version of the evaluation pipeline from the course's earlier modules, found in the notebook 001_prompting.ipynb. He works in that notebook, writes an initial meal plan prompt, evaluates it, and then repeats the loop of applying a technique and re-evaluating.